**Effort and thinking: which parts are beta on Google Cloud**

Effort is available without a beta label on Claude Models on Google Cloud (Anthropic managed), the Claude API that Anthropic runs for Google Cloud projects, although per-message effort is in beta. Thinking follows a similar pattern. Adaptive, extended, interleaved and preserved thinking are unlabeled, and so is turning thinking off, while progress updates and thinking titles are beta. Task budgets are beta as well. Model support for each control appears in the Availability section of its page.